`result.message.stop_reason` is the field to inspect on a `:succeeded` Message Batch result in the Claude API Ruby SDK. The `:succeeded` type alone doesn't establish that the reply is complete, because refused replies and cut-off replies are reported under that type too. Check the stop reason before using the text as a finished answer.

```ruby
result = entry.result # entry comes from results_streaming
if result.type == :succeeded
  puts "[#{entry.custom_id}] #{result.message.stop_reason}"
end
```